Reports, analytics, the campaign calendar, catalog usages and cloud organization details each show up in the names of tools that Claude can use with Bloomreach. The identifiers are `calculate_report`, `execute_analytics_eql`, `get_campaign_calendar`, `get_catalog_usages` and `get_cloud_organization_details`. Alongside them are `estimate_eql_cost` and `call_tool`. The plugin that provides all seven is Loomi Connect, found in the Claude marketplace.